An engineer who wants to understand Anthropic's calls against the company's Amazon S3 bucket can consult Anthropic's description of them in AWS CloudTrail terms. The calls exist because automated safety monitoring, which checks prompts and responses for misuse, needs data held in that bucket: Anthropic's systems put Sealed Safety Data there and later read it back. This is normal behavior for customer-owned storage under Enterprise Frontier Safeguards.